**Context editing: an exception among the free wins**

Context editing falls under token hygiene, which Claude Platform counts among the free wins that lower spend without lowering quality. It carries a caveat, though. Anthropic measured it on two runs: on the short one it cost more than it saved, and on the long one it changed nothing. The results are internal and directional, so its value should be measured on the actual workload rather than assumed.